**Fewer hosts in the event than on the Claude Tag domain entry**

*We keep a long list of hosts on one domain entry in a Claude Tag Bundle, and the Activity Feed event for my last edit shows only some of them. Did my change drop hosts?*

Look at `hosts_truncated` before concluding that. In `ccr_agent_proxy_rule_created` and `ccr_agent_proxy_rule_updated`, the `hosts` field carries the entry's hosts, and `hosts_truncated` is `true` when a long list was cut. If the flag is set, the event is incomplete, and reading the Bundle's domain entries shows what is stored.

A completely empty `hosts` has another explanation: organizations that use a customer-managed encryption key, or couldn't be checked for one, get rule events with that detail left out. The Claude Tag API is a beta available to Claude Enterprise organizations only.